# How to make a first call to List local sessions in the Claude Compliance API

The List local sessions endpoint of the Claude Compliance API returns session records, such as sessions that ran in Cowork or Claude Code, across the organizations that your key may read. A first call from the command line takes four steps.

1. Put your compliance API key in the environment variable `ANTHROPIC_COMPLIANCE_API_KEY`. The request reads it from there and sends it as a bearer token in the `Authorization` header.
2. Target `https://api.anthropic.com/v1/compliance/apps/sessions/local` with the GET method. The basic call has no request body and no query parameters.
3. Add the version header, `anthropic-version: 2026-10-21`.
4. Run the command:

```bash
curl https://api.anthropic.com/v1/compliance/apps/sessions/local \
    -H 'anthropic-version: 2026-10-21' \
    -H "Authorization: Bearer $ANTHROPIC_COMPLIANCE_API_KEY"
```

Success is HTTP 200 with a JSON object. The top level is not a bare list: the sessions are in the array under `data`, one object per local session, ordered by `created_at` descending.

Because this call sets no `limit`, the default maximum of 100 results applies. The parameter accepts values from 1 to 500. When more sessions exist, pass the response's `next_page` value back as the `page` query parameter. Pagination runs forward only, and `next_page` is null when no further page exists.